Players of a text-based escape room keep asking for a recap button. The developer notices that the API already produces a tidy digest of the session and considers displaying it directly. The door code, however, lives in the system prompt with a rule against revealing it.

That digest is the `compaction` block created by threshold compaction, a beta feature of the Claude Messages API (header `compact-2026-01-12`, edit `compact_20260112`) that replaces older context with a summary. It exists so Claude can continue the task, and it shouldn't be shown to end users. A summary can include confidential values even when the summarization prompt says to leave them out. This holds for custom `instructions` and for the default prompt on Claude Opus 5.6 and Claude Sonnet 5.6, which does tell Claude to omit protected values.

The app should append the block to `messages` for the next request and keep it off the screen.